**I sent our plugin to the Claude directory last week. Where do I see what's going on with it, and how long does review take?**

Go to the developer portal at claude.ai/directory/manage. It shows one status for each submission you've made to the Claude directory, whether that submission is a plugin bundle or an MCP connector. From that status you can tell which of three situations you're in: Anthropic is working on the submission, the submission is waiting on you, or it's live.

Review time isn't fixed, so there is no set number of days to count on. The status is the useful signal, because it shows whether you have something to do or the next move belongs to Anthropic.